Ranked by base price against the current lineup, Claude Fable 5.1 comes out on top. Figures are input / output per million tokens (MTok):

1. Claude Fable 5.1: $10 / $50
2. Claude Fable 5.2: $8 / $40
3. Claude Opus 5.6: $4 / $20
4. Claude Sonnet 5.6: $2 / $10
5. Claude Haiku 5.5: from $0.10 / $0.50

The price gap does not reflect a difference in size limits, because every one of the five models has a 1M-token context window and a 128K max output.